**I assumed a project's remote sessions always disappear along with the project. Is that safe to build on in a Compliance API cleanup script?**

No, that assumption is too strong. When you call Delete project in the Compliance API (Claude Enterprise only) on a project in the new projects experience, the call deletes the project with its remote sessions, and a session that is running stops. Even so, some of the project's remote sessions can remain afterward. Your script should report the project as deleted when it gets a 200, but it should not claim that all of the remote sessions were removed. Surviving sessions are one of several kinds of content that this delete can leave.